**`FlexibleOrchestrator.process()` runs workers sequentially on one model**

`FlexibleOrchestrator.process()` in the Claude Cookbook's Python orchestrator-workers recipe calls its workers one after another. Although the docstring speaks of running subtasks in parallel, the code is a plain `for` loop over the parsed tasks that prints a progress line such as `[1/3] Processing: ...` on each pass.

```python
for i, task_info in enumerate(tasks, 1):
    print(f"[{i}/{len(tasks)}] Processing: {task_info['type']}...")
```

The orchestrator call and every worker call pass the same `model=self.model` to `llm_call`, and that value defaults to `claude-sonnet-5-5`.